**Q: Someone told me Stairwell's best Claude prompt was just a single short sentence. True?**

True. Ben Smith, VP of Engineering at the cybersecurity company Stairwell, said: "The best prompt for Claude was 'Can you summarize this for me?'" Anthropic's case study on Stairwell contrasts this with other AI models, which it says required complex prompting and detailed guidance about data structure and the specific fields to extract. Claude, the case study says, delivered better results with simple instructions. The comparison describes Stairwell's experience with its own security data. Neither the other models nor the Claude model version are named.